A freelance developer maintains a cloud scraping program on Apify for a client. This week it has started failing, the client also wants a new field collected, and next month a second program is needed from scratch.

All three jobs fall to one part of the Apify plugin for Claude: the `apify-actor-development` skill. Its purpose is to develop, debug and deploy Apify Actors, which are serverless cloud programs for web scraping, automation and data processing. The plugin's listing names three occasions for using it: creating new Actors, modifying existing ones, and troubleshooting them.

The freelancer's week maps onto those occasions directly. Tracking down the failure is troubleshooting, adding the field is modifying an existing Actor, and next month's program is a new Actor. Deploying the finished Actors is covered by the same skill.